`status: "pending"` is what the create response shows for a dream in Claude Managed Agents, the asynchronous memory-curation job in research preview on the Claude API. The response is the full `dream` resource. It has a `created_at` timestamp, an empty `outputs` array, and null in `session_id`, `ended_at`, `archived_at` and `error`. An excerpt:

```json
{
  "type": "dream",
  "status": "pending",
  "outputs": [],
  "session_id": null,
  "created_at": "2026-04-29T17:04:10Z",
  "ended_at": null,
  "archived_at": null,
  "error": null
}
```